Between 30 and 60 references, grouped by category and running 60-150 lines, make up the bibliography of a protocol drafted with Anthropic's clinical-trial-protocol skill. Claude draws them from the research data that the skill's Step 1 produced. This bibliography is protocol Section 11, titled References, and it is written during Step 4 (operations and statistics) of the skill, which lives in the anthropics/healthcare repository on GitHub.